**I assumed the Expo connector on the Claude marketplace only drives whatever simulator I already have on my laptop. Is that how it works?**

No. According to its Claude marketplace listing, the Expo connector gives your agent on-demand cloud compute. That compute comes in two forms. The first is iOS simulators and Android emulators, which the agent uses to test an app. The second is build machines, which produce release builds. Both the test devices and the build machines are described by the listing as cloud resources available on demand, so the agent can check an app on a simulated device and then produce a release build through the same connector.